A developer of a crossword-generation tool is upgrading from Claude Fable 5.1 to Claude Fable 5.2. Her requests never specified how hard the model should reason, and she worries that the new version might start from a different baseline or drop some of the settings she planned to try.

The control in question is the effort parameter, which sets how deeply the model thinks. On Claude Fable 5.2 and Claude Mythos 5.2, all five effort levels are supported. When a request doesn't set one, the default is `high`, the same default as on Claude Fable 5.1.

Her unmodified Messages API requests therefore run at `high` both before and after the upgrade. If she later wants a different depth for easy clue-writing than for full-grid construction, she can pick any of the five levels, guided by the recommended effort levels published for Claude Fable 5.2.